A freelance integrator has found the list of Zoom Scribe endpoints but still can't decide whether to use the synchronous call or batch jobs, and she wonders how webhooks fit in. She is reading the wrong file for that question.

In the Zoom plugin, a partner-built Claude plugin in Anthropic's knowledge-work-plugins repository, the work is split in two. The AI Services reference, `skills/rest-api/references/ai-services.md`, is meant for endpoint discovery and inventory: it tells her which paths, methods and operation IDs exist. Guidance on workflow, webhooks and mode selection belongs to the plugin's `scribe` skill, which the reference links as `../../scribe/SKILL.md`. She keeps the reference open to look up exact paths and turns to the `scribe` skill to choose a mode and plan the flow.